**Writing a runbook. For "add a Managed Agents webhook endpoint" and "rotate its secret", should I list commands or manual steps?**

List manual steps for both. Managed Agents webhooks, the signed POST requests that Anthropic sends to your HTTPS endpoint when a resource changes state, are managed only in the Console, on the page Manage -> Webhooks. That page is where you register an endpoint, and it also supports rotating the endpoint's signing secret. No programmatic endpoint-management API exists yet, so there is no call to script for either task.

For the registration step, add a reminder to store the `whsec_`-prefixed signing secret immediately, since it is shown once at creation. The SDK reads it from the `ANTHROPIC_WEBHOOK_SIGNING_KEY` environment variable.